attribution-channel-economics belongs to Attribution PPC & Organic - Automations.app, a Claude marketplace plugin of 16 read-only skills. The listing directs users to it when blended acquisition economics is the primary task. What it calculates is total deduplicated paid spend, and it does so in the same currency and the same window as verified first-party outcomes.